A technician support tool for farm machinery answers questions like "What torque does the axle bolt take?" The developer currently turns all 300 pages of a service manual PDF into images and sends them to Claude with each question, though the answer sits on a single page.

On the Claude API, PDFs and images are tokenized by pixel area, at roughly one token per 28×28 patch. Rasterizing every page, meaning converting it into pixels for the context window, makes him pay for the whole manual to use one paragraph.

The cheaper route treats the PDF like any other large artifact. He uploads the file and lets Claude extract just the pages or passages it needs. It is the same treatment that works for big CSV files, which are uploaded via the Files API and mounted into the code execution tool's sandbox.